An observing planner for amateur astronomers counts every lost piece of reasoning under one alert, "context lost", and nobody can tell which bug to chase. It mixes Claude Sonnet 5.5 and Claude Opus 5.5 on the Claude API.

With the preserved-thinking beta header on, the reason given for a dropped thinking block (replayed reasoning from an earlier turn) names the cause, so split the alert three ways:

- `model_binding_mismatch`: the current model cannot read blocks from the model that produced them, as when Claude Opus 5.5 blocks go to Claude Sonnet 5.5. Look at the model router.
- `prefix_binding_mismatch`: the history was edited while `prefix_mismatch_behavior` was `"drop_block"`. Look for code that rewrites earlier turns.
- `organization_binding_mismatch`: a Claude Sonnet 5.5 block came from an account other than its producer or a linked one. Look at account routing.